**Taking built-in tools away from Claude in the terminal**

An organization that wants certain built-in tools off limits in terminal Claude Code can name them in the Enterprise Admin Console. The place to do it is the **Capabilities** page of **Desktop 3P**, in the **Disabled built-in tools** field, and listed tools become unusable for Claude. Administrators should check developers' versions when a web tool is set to **Code only**, because Claude Code releases up to and including 2.1.358 leave that web tool in place.